Financial documents can be rich with charts and graphs, and analyzing that kind of material was where Claude's vision capabilities mattered to one financial services customer. Anthropic's case study calls those capabilities crucial for BlueFlame AI, a small North American company that serves alternative investment managers. No particular Claude model version is identified in that account of BlueFlame's work.